Wind-turbine inspection reports at an energy firm are reviewed by an agent on Claude Managed Agents, running Claude Opus 5. A missed defect is costly, so the developer opens the system prompt with pleas such as "try as hard as you possibly can" and wishes there were a real setting for it.

There is one. On July 22, 2026, Claude Managed Agents added an `effort` level to an agent's model configuration. The developer passes `effort` inside the `model` object when creating the agent, so the level becomes part of the agent's configuration and no longer depends on prompt wording.

Claude Opus 5 (`claude-opus-5`), launched on July 24, 2026, treats effort as its primary steering control and supports `low`, `medium`, `high`, `xhigh` and `max`. The `max` level is meant for capability-critical work, which makes it the candidate for this inspection agent.